After mapping a directory group to a new seat tier in Claude for Government, an owner at a very large agency sees that some members still show their old tier. She is drafting a ticket asking the identity team to force a sync.

The sync isn't needed. Claude for Government applies each push from the identity provider to the user list through a **reconciliation** pass, and adding or removing a mapping on the **Group mappings** page starts a full reconciliation by itself. Existing users are re-evaluated without waiting for the identity provider's next sync. In a very large directory this can take hours, so she should allow time before treating it as a fault. If an existing member still hasn't moved, the mapped tier may be full, in which case they keep their current tier or stay **Unassigned**.